**I'm new to the Compliance API. Do the chat and file endpoints cover the same ground as the Activity Feed?**

Their scopes differ. The content endpoints of Anthropic's Compliance API serve Claude Enterprise data only. That group consists of the endpoints for chats, files, projects, project attachments, and session transcripts, both local (sessions on users' machines) and remote (sessions in the cloud).

The Activity Feed, at `GET /v1/compliance/activities`, has a wider reach: it surfaces administrative and resource events across the whole organization. Use the feed when you want an organization-wide record of events, and use the content endpoints when you need the chats, files, projects, attachments, or transcripts themselves, keeping in mind that these come only from Claude Enterprise.